**The limits of confirming an async tool call**

Confirming an async tool call in Claude Managed Agents (beta) approves the call's input and nothing beyond it. Async tool calls are made from the agent's scripts, and other calls can run while one waits for you. During that time they can change three things that the waiting call may read: files, the shell's working directory, and the shell's environment variables. None of that state is covered by your confirmation, so the call can run against different contents than existed when it began waiting.